An engineer at a podcast studio is wiring up two tools, one that records a Zoom call locally and one that broadcasts it live, and cannot tell which credential each should request. The Zoom Meetings API has separate token endpoints per meeting, which the partner-built Zoom plugin for Claude lists in its `meetings.md` reference in `anthropics/knowledge-work-plugins`:

```
GET /meetings/{meetingId}/jointoken/local_recording
GET /meetings/{meetingId}/jointoken/live_streaming
GET /meetings/{meetingId}/token
```

For the recorder, the first path returns the meeting's join token for local recording (`meetingLocalRecordingJoinToken`). For the broadcaster, the second returns a join token for live streaming (`meetingLiveStreamingJoinToken`). The third path, without `jointoken`, gets the meeting's token (`meetingToken`). Each is a `GET` against `https://api.zoom.us/v2`. Because scopes are defined per operation, the engineer should confirm them on each Zoom API Hub operation page first.